**Q: If Claude is going to write code against my tools, how do I tell it what shape the output has?**

Put it in the tool's `description`. The Claude Cookbook tutorial on Programmatic Tool Calling (November 24, 2025), the Claude API feature where Claude writes code that calls tools, ends each description with a "RETURN FORMAT" part. It says whether the JSON string holds an array (not wrapped in an outer object) or a single object, says to parse it with `json.loads()`, and gives sample output. The one for `get_custom_budget` reads:

```
RETURN FORMAT: Returns a JSON string containing a SINGLE OBJECT (not an array). Parse with json.loads() to get a dict. Example: {"user_id": "ENG001", "has_custom_budget": false, "travel_budget": 5000, "reason": "Standard", "currency": "USD"}
```

`get_team_members` and `get_expenses` declare arrays instead.